Someone at an event-planning agency has a Markdown file of seating-chart rules and wants Claude to treat it as a reusable capability. The file starts straight with a heading, and nothing in it labels what it is called or what it is for.

To be an Agent Skill's `SKILL.md`, the file needs YAML frontmatter, a block of metadata at the top. Two fields are required, `name` and `description`:

```markdown
---
name: planning-seating-charts
description: Builds seating charts from guest lists. Use when arranging tables for an event.
---
```

These two fields are the metadata that is pre-loaded at startup, while Claude reads `SKILL.md` itself only when the Skill becomes relevant. The `name` allows at most 64 characters, using lowercase letters, numbers and hyphens. The `description` must be non-empty and at most 1,024 characters.